Getting workflows to run every Monday, at month-end, or whenever a new lead arrives is the middle step of a three-part setup. Before it, an owner links CRM, accounting, email and payment tools with one click apiece, beginning with just one if preferred. The scheduling itself happens after installing the Small Business plugin and choosing which tasks to hand over. The last step is approval: Claude presents its plan ahead of acting, and the owner controls how frequently approval is requested. Anthropic describes this sequence as the way to start with Claude for small business.